# Review of an onboarding draft for Claude Code 0.2.36

A teammate wrote setup notes for a group that ran Claude Code 0.2.36, one of the versions dated April 2, 2025. The reviewer checked each line against the release that introduced the feature.

```
# Team setup for Claude Code 0.2.36
1. Add our MCP server: claude mcp add-json <n> <json>
2. Set MCP_TIMEOUT if the server starts slowly.
3. Pass several values at once to claude config add.
4. API keys are kept in the Keychain on every machine.
```

**Line 1: approved.** An MCP server is a program that implements the open MCP standard. Version 0.2.36 added `claude mcp add-json <n> <json>`, which added such a server from a JSON string, so the command matched the team's version.

**Line 2: change requested.** The `MCP_TIMEOUT` environment variable, which configured the MCP server startup timeout, arrived in 0.2.41. That is a later version than the one in the heading. Either the heading had to name 0.2.41 or the step had to go.

**Line 3: change requested.** Support for multiple values came in 0.2.37, again later than the team's build. From that version, both `claude config add` and `claude config remove` accepted several values, separated by commas or by spaces. The reviewer asked that the corrected step mention both commands and both separators.

**Line 4: change requested.** The version was fine, since 0.2.30 began storing API keys in the macOS Keychain. The words "every machine" were wrong, because that change was Mac-only.

**Resolution:** the author raised the heading to 0.2.41, which covered lines 1 to 3, and limited line 4 to Macs.